A `write:members` Admin API key is the credential that a Claude Enterprise organization uses to sign members out with the beta request `POST /v1/organizations/users/{user_id}/sign_out`. The key keeps working after the person who created it changes role. It also keeps working after that person leaves the organization.